**TypeScript worker, self-hosted Managed Agents. Does `memorySyncIntervalMs: null` just mean "download once, skip the periodic sync"?**

It goes further and switches memory support off completely. With `null` in TypeScript, `None` for Python's `memory_sync_interval` or a negative `MemorySyncInterval` in Go, the `EnvironmentWorker` neither downloads nor syncs memory stores. A session that has stores attached then runs without them, although its system prompt still describes those stores to the agent. Reserve this setting for workers whose sessions never attach a store.

With memory support enabled, the worker is stricter. If a session has stores and its work item arrives without a `secret` (the per-session credential used to access them), the work item fails instead of running with no memory.